Claude can make mistakes on complex, open-ended tasks, such as referencing a form field that doesn't exist or missing a required one. An Agent Skill, the instructions and scripts Claude draws on for such work, should therefore build in checks where the stakes justify them. Critical operations call for validation or verification steps, for instance a script that reports specific problems before anything is changed. Quality-critical tasks call for a second safeguard, feedback loops.